*Since we began trimming old tool results, our budget check crashes before Claude Haiku 5.5 is even asked to answer. All it does is call `count_tokens`. How can counting fail?*

`/v1/messages/count_tokens` runs the same preserved-thinking check as `/v1/messages`. On Claude Haiku 5.5, each thinking block is bound to the `system` prompt, `tools` and messages that preceded it, and trimming an old tool result changes that history.

In `error` mode (`thinking.block_binding.prefix_mismatch_behavior` set to "error"), the counting endpoint rejects a mismatched replayed block with the same 400 that the Messages call would return. A harness that counts before each request therefore meets the error there first. The `anthropic-thinking-prefix-mismatch` diagnosis header comes along when present, but it is unpublished and may change or stop, so never depend on it.